During a two-month database migration, a furniture importer switched off the service that copies its Claude Enterprise cloud sessions. The developer now plans to restart it from the date saved before the shutdown.

That date is too old for incremental polling in the Compliance API. On `GET /v1/compliance/apps/sessions/remote` with `order_by=updated_at`, the first page's `updated_at.gte` or `updated_at.gt` must fall within the last 30 days.

After a longer break, the recovery takes two steps. First, the service lists every session once in the default order (`order_by=created_at`), following `next_page` to `null` and fetching transcripts. Then it resumes polling, counting that full listing as its last completed run and setting `updated_at.gte` to about 2 hours before the listing started.

A startup check can automate the choice: if the computed start time is more than 30 days old, the service runs the full listing.